An account manager hears that defective sensor mounts have already reached her customer. She remembers that the contract sets a time limit for telling them, but she cannot find the agreement and does not recall the limit.

In Claude for Manufacturing, the `ncr-writeup` skill automatically drafts an escape notification, the message telling a customer that suspect parts reached them, whenever containment places parts at a customer. The draft is normally set against the contractual clock. When the customer's contractual terms are unavailable, the skill still drafts the notification, leaves out a computed deadline, and asks where the terms are recorded. Its instruction on the point is short: "Do not guess a window." The draft is shown to a person, who sends it; nothing goes to a customer unattended.